**Keeping agent changes off main**

Every change an agent makes in the pipeline should reach the codebase as a PR, never as a direct push to main. Branch protection enforces this, which lets a team hand Claude Code jobs like lint fixes, regenerated documentation, and responses to review comments triggered by `@claude` mentions. In the AI-native SDLC playbook these jobs are the write steps, and they go behind the existing gates rather than around them.